**A separate database role for migrations, and other customizations**

A separate database role for migrations is the one customization that adds steps to a self-hosted Claude Managed Agents upgrade on both Kubernetes and Docker Compose. The other triggers differ by platform. On Kubernetes they are the egress gateway, your own sandbox image and the Files API. On Docker Compose the other trigger is agent identity. Any of these means following the "Customized deployments" steps while preparing the new release.